**Q: Writing a runbook. What's the checklist for retiring setup tokens on an MCP tunnel in Claude Enterprise? We ended up with two of them.**

A setup token lets the setup component add a certificate authority (CA) to the tunnel. Go through this list once per token, so twice in your case:

1. An Owner revokes the token under **Setup tokens** on the tunnel's page in claude.ai, unless it's already revoked.
2. The engineer prints the CA fingerprint of each install of the tunnel.
3. The Owner matches those fingerprints against **Certificates** on the tunnel's page.

A token that was revoked earlier still gets steps 2 and 3. Your runbook can also note that a tunnel that never had a setup token skips the whole list.